**Seeing slash commands and effort in telemetry**

To tell which slash command a prompt ran, or what effort level a request used, a team can read attributes that Claude Code began emitting over OpenTelemetry in 2.1.117. Effort is reported, for models that support effort levels, as `effort` on `api_request`, `api_error`, `token.usage` and `cost.usage`. Slash commands show up on `user_prompt` events as `command_source` and `command_name`. Custom and MCP command names stay redacted by default, and revealing them requires `OTEL_LOG_TOOL_DETAILS=1`.